**Review questions for a `bump-plugin-shas` workflow**

These questions help when reviewing a workflow that calls `bump-plugin-shas`, the action in anthropics/claude-plugins-community that refreshes pinned SHAs for external plugin marketplace entries.

*Is the action pinned?* After `actions/checkout@v4`, the step should read `uses: anthropics/claude-plugins-community/.github/actions/bump-plugin-shas@<PINNED-SHA>` with a real commit SHA. The README rules out `@main`. Its example triggers are the cron schedule `'23 7 * * *'` and `workflow_dispatch`.

*Is the CLI version pinned?* The default for `claude-cli-version` is `latest`, and the README advises pinning it in the workflow.

*Do the other defaults fit?* Unless overridden, the action reads `.claude-plugin/marketplace.json` (`marketplace-path`) and permits `github.com gitlab.com bitbucket.org` (`allowed-hosts`), the SSRF allowlist it shares with the `validate-plugins` action. `npm-registry` stays empty unless an internal mirror is wanted.

*Are deliberately unpinned plugins listed?* They belong in `sha-exempt`, the same list that `validate-plugins` uses. The nightly run re-pins any that are left out.

*Does a pinned plugin need to stay where it is?* Put it in `freeze-shas`, which holds the current `source.sha` until the name is removed, as in a security freeze pending an upstream fix-forward. An exempt entry has no SHA, while a frozen one keeps its own.

*Are the frozen names spelled correctly?* A name that matches no pinned entry, or that lies outside `[a-z0-9-]{2,64}`, leaves the pin unprotected and raises a workflow `::warning`, so a typo cannot fail silently.

*Where is the CI evidence?* It is the bump run itself. GitHub's recursion guard stops pull requests opened with the default `GITHUB_TOKEN` from triggering `on: pull_request` workflows, so the action validates inline before opening the PR instead of relying on a GitHub App.